**People in our org switch models once and then never return to our default. Is there a way to reset every new Claude chat?**

Turn on "Always start with the default model and effort level," a Claude Enterprise setting. Normally a user's next conversation opens on the model they last used. With this switch on, new conversations start on your default model at the default effort level. Two exceptions: existing chat projects keep the user's last-selected model, and members with Auto through the model router (beta) start new web and desktop chats in the unified Claude experience on Auto.

In Organization settings > Models, under Default model:

1. Select "Choose a specific model" and choose a model.
2. Turn on the switch.
3. Click "Save."

The setting isn't available with Anthropic's recommended default.